**Troubleshooting: `workspace_human_review_disabled` in Claude Managed Agents**

**Symptom.** Creating a Claude Managed Agents session, or sending a message to one, returns a 400 error with the code `workspace_human_review_disabled`. A second form of the same problem shows no error at request time: in some workspaces the request succeeds and the session fails when it runs.

**Cause.** The workspace has Anthropic Human Review off and isn't allowed to run sessions. Anthropic Human Review is the review of automated safety monitoring findings by a small team at Anthropic. Turning it off can stop existing sessions as well as new ones.

**Diagnosis.** With review off, sessions run only if the answer to every question below is yes.

1. Are you using Claude Platform directly, with no cloud provider in between?
2. Does the workspace use Enterprise Frontier Safeguards (EFS) for your own organization, and not to offer EFS to your customers?
3. Is the workspace free of any attached user profile?

A single no explains the failure.

**Fix.** Run the sessions in a workspace that has Anthropic Human Review on, which avoids these limits. An EFS workspace can't be switched, since review is always off there and your own team reviews a Safety Case in place of Anthropic's team. For other workspaces, an Organization Admin configures the setting on the Data retention page (platform.claude.com/data-controls/retention). Wait up to 2 hours for a change to take effect before treating a retry as conclusive.

**Related symptom.** If dreams in Claude Managed Agents have stopped, the three questions don't help. Dreams don't run in any workspace where Anthropic Human Review is off.